**Programmatic tool calling**

Programmatic tool calling is a Claude API feature in which Claude writes a script that calls your tools, and the code execution tool runs that script in a container. Tool results are delivered to the script. Claude reads only what the script prints, so bulky results never become part of its input tokens. In a Claude Academy example, 40 engineers' timesheets stayed with the script and Claude received a short printout. The feature runs on the Claude API, Claude Platform on AWS and Microsoft Foundry deployments hosted on Anthropic, and Claude Haiku 4.5 doesn't support it.